**Q: Where would I see that zero data retention got switched off for Claude Code, and what happens to the content afterward?**

The Claude API's compliance activities feed (`GET /v1/compliance/activities`) records it as `org_claude_code_zero_data_retention_disabled`, whose object name is `OrgClaudeCodeZeroDataRetentionDisabled`. This activity means that a primary owner disabled zero data retention for Claude Code. From then on, Claude Code content is retained according to the organization's data retention settings. To list only these activities, pass the type in the `activity_types[]` query parameter, which cannot be combined with `exclude_activity_types[]`:

```
GET /v1/compliance/activities?activity_types[]=org_claude_code_zero_data_retention_disabled
```